Mid-conversation system messages, `role: "system"` entries inside the Claude Messages API `messages` array, are an unreliable carrier for the user's words on Claude Sonnet 5.5 and Claude Haiku 5.5 when placed directly after a tool result. Both models are trained to resist prompt injection through tool results. They might treat the message as untrusted text and ignore it. For these two models, the user's words go in a `text` block after the last `tool_result` in the same `user` message.